Keeping one voice across a multi-segment video takes a deliberate step: extract the audio from segment 1 and supply it through `--reference-audio`. The prompt can mention it explicitly as `@Audio1`, the first audio reference's label, though that is optional. Without the lock, every segment gets a newly generated voice character and the voice drifts. The QuickDesign skill (quickdesign plugin, anthropics/claude-plugins-community) makes this a standing rule for Seedance 2.0 Reference-to-Video, whose native audio is enabled by default.